Changing a Zoom Phone voicemail's read status and deleting a voicemail are handled by two APIs, Update Voicemail Read Status and Delete a voicemail. That pair makes up the whole associated list for both voicemail write scopes among Zoom's classic OAuth scopes, according to the Zoom plugin's `classic-scopes.md` in Anthropic's knowledge-work-plugins repository. Your own voicemail information falls under `phone_voicemail:write`, and all users' voicemail information falls under `phone_voicemail:write:admin`.